`type`, `id`, `bundle_id`, `read_only`, `last_used_at`, `created_at` and `updated_at` are the fields that a Bundle credential gains in a response from the Claude Tag API (beta, Claude Enterprise organizations only). `type` is always `bundle_credential`, `id` starts with `apc_`, `bundle_id` is the Bundle's ID, and `read_only` is `true` for a read-only credential. The fields of the add request come back too, except that `auth` omits every secret field, such as a bearer header's `value` or a Google service account's `key`.